Five cloud platforms carry token counting for the Messages API with all models: Amazon Bedrock, Claude Platform on AWS, Claude Models on Google Cloud (Anthropic managed), Claude Models on Google Cloud (Google managed) and Microsoft Foundry. The feature estimates the input tokens in a message before Claude receives it. Amazon Bedrock (bedrock-runtime) is a separate entry from Amazon Bedrock, and its model support for token counting is narrower.